# How to update a pinned subject after a Claude Tag channel's agent ID changes

In Claude Tag's federated agent access, a rule can be pinned to one agent's full subject, a value ending in `/agent/cagt_...`. Such a pin can sit in a gateway mapping, an AWS trust policy condition, a Google Cloud IAM binding, or a VPC Service Controls rule. It can stop matching when the channel's agent ID changes.

**When to follow these steps.** A Slack channel that is deleted and recreated gets a new agent. A channel's agent ID can also change when the channel is shared with another workspace in your Enterprise Grid, or when that sharing ends. Update the rule whenever the ID changes.

1. Open the channel's **Advanced** tab and copy the subject shown there.
2. If the tab shows no subject, or the one it shows is already in your rule, log the verified subject of each rejected request. A subject found this way can belong to an agent that several channels share.
3. Compare the candidate with your **Subject prefix**, `wimse://identity.anthropic.com/org/<your organization ID>/agent/`. Add the subject only if it starts with that prefix.
4. Go through the subjects already in the rule and remove any that fail the same prefix test.

**If the list changes too often to maintain.** Replace the pins with a rule that accepts every subject starting with your **Subject prefix**. That is the minimum form of the subject check. For the sample gateway, it takes the form of an `organization_principals` entry in `config.yaml`.